Dmitri maintains a lightweight Model Context Protocol (MCP) client as a side project. Users have asked him to show servers' suggested answers in forms, and he fears it means learning a whole new mechanism.

The feature is default values in elicitation, where an MCP tool requests information on demand. SEP-1034 (created 2025-07-22, Final) gave three reasons for its design. It followed the precedent of `BooleanSchema`, which already had `default?: boolean`, rather than creating new mechanisms. It made defaults optional to ensure backward compatibility. It also aimed to keep client implementations simple.

Dmitri needs to read the optional `default` on `StringSchema`, `NumberSchema` and `EnumSchema` and pre-populate the matching form field. The proposal's working implementation showed that clients need about 10 lines of code to display defaults. He should check the current MCP specification before shipping, as SEP-1034 excludes later changes.